**I assumed that hooking Google Calendar up to Claude only lets it read my events, and that I'd still have to make every change myself. Is that how it works?**

No, the connection lets Claude act on the calendar as well as read it. According to the Google Calendar listing in the Claude marketplace, once Google Calendar is connected Claude can create new events, update existing ones, and respond to invitations.

On the reading side, Claude can search your calendar for events, check your availability, and find free time slots. It can also help you prepare for meetings. For example, you could ask Claude to find an open slot this week and then create an event in it.